`releases-only` is a flag for marketplace entries in the `tracking-config` file of the `bump-plugin-shas` action (anthropics/claude-plugins-community). A flagged entry bumps to the commit that the tag of the latest published GitHub release points at. The lookup uses `releases/latest`, counts only non-draft, non-prerelease releases, and dereferences annotated tags. For a `path:` subdirectory entry, the release is that of the whole upstream repository. The flag works for github.com only; a flagged GitLab or Bitbucket entry is skipped with a warning, and its pin never advances.